**The `workspace:manage_tunnels` scope and the rule that carries it**

`workspace:manage_tunnels` qualifies a federation rule for programmatic access, the Workload Identity Federation mode of MCP tunnels (research preview on Claude Platform). During tunnel creation, select such a rule in the **Federation rule** picker or click **Create federation rule** to add one inline. Rules are org-level and are not stored on the tunnel, so the rule's `fdrl_...` ID is found on the **Rules** tab of the Workload identity page.